**I'm new to plugins and curious what the ralph-loop state file looks like right after setup. How does the script produce it?**

The ralph-loop setup script, `scripts/setup-ralph-loop.sh`, writes `.claude/ralph-loop.local.md` with a bash heredoc, as shown in the plugin-dev toolkit's plugin-settings reference:

```bash
cat > ".claude/ralph-loop.local.md" <<EOF
---
iteration: 1
max_iterations: $MAX_ITERATIONS
completion_promise: "$COMPLETION_PROMISE"
started_at: "$(date -Iseconds)"
---

$PROMPT
EOF
```

Between the two `---` lines sits YAML frontmatter, the structured header of the file. It has four fields: `iteration` starts at 1, `max_iterations` holds the limit passed to the script, `completion_promise` is written in double quotes, and `started_at` records the output of `date -Iseconds`. Below the frontmatter, the prompt itself becomes the markdown body of the file.